A single Linux machine can be the home for the software that gives claude.ai members access to an internal Model Context Protocol (MCP) server, provided the Claude Enterprise organization has access to MCP tunnels. You deploy the tunnel stack onto that host, then confirm the result by trying a tool call from Claude rather than from a browser or `curl`. Kubernetes has its own method, Helm. On a Linux host, the setup is done with Docker Compose.